Two papers on an identical topic may appear in opposing groups on a literature map drawn by Claude. That placement is expected. A keyword tree would file such papers side by side, hiding the fact that they argue different positions. Claude separates them because it is clustering by argument, which turns the map into a view of who disagrees with whom across the literature.